**I saw something called Whenever in the Claude marketplace. What would I actually use it for?**

Whenever is a plugin in the Claude marketplace for working with Whenever workflow automations. Its listing sums up the purpose in one line: "Build and manage Whenever workflow automations from Claude." That covers two jobs. You can create new automations, and you can manage them, and in both cases you do the work from inside Claude. The automations themselves are Whenever's, while Claude is the place where you build and handle them. To get the plugin, its marketplace page has an "Add to Claude" button, which opens in a new tab.